**When the evidence is missing**

An online school's release script recovers from failed uploads by adopting whichever version of its tutoring plugin is newest. One day, on a key that several jobs share, the newest version has `release_notes` set to `null`, so nothing ties it to this particular run.

The Claude Platform Plugins API rule for that case is conservative: if `release_notes` is `null`, or ownership can't be determined for some other reason, regard the plugin or version as not yours.

What follows depends on the failed request. After Create a version, with no newer version identified as yours, send the upload again and accept that two identical versions may result if the first attempt was stored. After Create a plugin, an existing plugin that isn't yours is handled as a `plugin_name_taken` error. Unique `release_notes` on each build help the script avoid this dead end.